To show what a filled-in nonconformance report (NCR) looks like, a shortened YAML record walks through a single measurement, containment at each of the five locations, and a defect that has recurred. Everything identifying in it, including the Fairview site, the named staff, the customer Example Aerospace and the part numbers, is invented for illustration. The recurrence portion reads:

```yaml
recurrence: recurrence_prior_capa_failed
prior_ncrs_found: 1
history_searched: true
```

This record, marked `contract_version: 4`, is the worked example in the NCR handoff contract of the claude-for-manufacturing plugin in anthropics/claude-plugins-official on GitHub.